**Q: What retrieval scores did the reranking pipeline in the Claude Cookbook RAG guide end up with?**

The recorded run of "Retrieval augmented generation" (Claude Cookbook, published July 2, 2024) tested its Level 3 pipeline, which pairs summary indexing with re-ranking by Claude, on 100 questions. The final averages were:

- Precision: 0.4367
- Recall: 0.6933
- Mean Reciprocal Rank (MRR): 0.8650

For comparison, the basic RAG pipeline scored 0.43, 0.66 and 0.74, so MRR gained the most. These figures belong to one specific setup: Claude 3 Haiku generated the output and Claude 3.5 Sonnet acted as the judge. Running the notebook again on current models should produce different absolute values.